**Q: I'm fairly new to this and building a small tutoring chat in TypeScript. The student asks something, Claude answers, the student follows up, and so on. I started with `query()` from the Claude Agent SDK. Is that the natural fit for back-and-forth?**

The closer fit is the V2 Session API, the set of functions prefixed `unstable_v2_`. The V1 `query()` function follows a single prompt flow, whereas V2 supports multi-turn conversations, meaning exchanges that continue over several messages. You open a session with `unstable_v2_createSession`, submit a message with `session.send()`, and read the reply from `session.stream()`. For a working sample, the hello-world-v2 example in the anthropics/claude-agent-sdk-demos repository has a multi-turn mode:

```bash
npm install
npx tsx v2-examples.ts multi-turn
```